Every piece of cloud setup at a game studio goes into a shell script. Its DevOps engineer wants the encryption key for the studio's Claude dialogue tool created the same way.

The gcloud CLI handles this for customer-managed encryption keys (CMEK) with Google Cloud KMS. The key lives in a key ring, and this first command can be skipped if one already exists to reuse:

```bash
gcloud kms keyrings create <your-keyring-name> \
  --project=<your-project-id> \
  --location=<region>
```

The second command creates the key with its organization label:

```bash
gcloud kms keys create <your-key-name> \
  --project=<your-project-id> \
  --location=<region> \
  --keyring=<your-keyring-name> \
  --purpose=encryption \
  --protection-level=hsm \
  --labels=anthropic-org-<ORGANIZATION_UUID>=true
```

`<region>` is the key's location, such as `us-east5`, and `<ORGANIZATION_UUID>` is the Anthropic organization ID in lowercase. Leaving out `--protection-level=hsm` produces a software-protected key, although Anthropic strongly recommends HSM protection.